# Design note: what a Code session inherits from Claude Desktop on 3P

Claude Desktop on 3P carries its backend, tools and instructions into Code sessions, where Claude Code does the work. This note describes where each piece is handled.

**Backend.** The provider and endpoint of a Code session match those of tasks. They come from `inferenceProvider` and the credential keys `inferenceAnthropicApiKey`, `inferenceAnthropicAws*`, `inferenceAnthropicGoogleCloud*`, `inferenceBedrock*`, `inferenceVertex*`, `inferenceFoundry*`, `inferenceGateway*` and `inferenceCredentialHelper*`. Credentials match as well, but a design should allow for two cases where they differ: the organization's launcher starts the session, or an SSH session relies on an AWS or Google sign-in on the host.

**MCP servers.** Servers that an administrator defines in `managedMcpServers` are available in Code sessions too. Connecting and authenticating to them is the app's job. All that reaches the Code session is the list of tools that results.

**Timeouts.** `mcpToolTimeoutSec` is the administrator's limit for a single MCP tool call, and Code sessions observe it. A user who sets `MCP_TOOL_TIMEOUT` does not change the outcome, because the app key takes precedence over the user's value.

**Instructions.** The text in `organizationInstructions` is added to the session's system prompt, positioned after Claude Code's own prompt. It supplements project guidance: instructions in `CLAUDE.md` continue to apply. An organization can put a rule that holds for all of its developers in `organizationInstructions` and leave each project's `CLAUDE.md` in place.